**What bookkeeping does `client.beta.messages.thread` take off my hands in Python? Tired of 400s from hand-built continue requests.**

The SDK thread helper for Claude message threads (beta) applies the field rules for you. It leaves the create-only fields, `system` and `tools`, out of continue requests, where they would cause a 400 error. It also sends the fixed fields, such as `model` and the top-level `cache_control`, again on every turn, and it adds the beta header. You set the fields once and then pass only messages:

```python
client = anthropic.Anthropic()

thread = client.beta.messages.thread(
    model="claude-opus-5-6",
    max_tokens=1024,
    cache_control={"type": "ephemeral"},
    system="You are a cooking assistant.",
)

thread.send({"role": "user", "content": "I have leeks and potatoes."})
reply = thread.send({"role": "user", "content": "Suggest a soup."})
```

The second `send` omits `system` and repeats `model` and `cache_control`.